Ingrid maintains an agent that sorts repair requests for a property management company. She suspects the conversation is getting long, and she wants to see how many entries it holds as the agent works.

With the Anthropic Python SDK's beta tool runner, which manages the tool-calling loop, she can look at the conversation history from inside the loop. The Claude Cookbook compaction tutorial (November 24, 2025, SDK 0.74.1 or later) copies `runner._params["messages"]` into a list on each turn and prints its length:

```python
runner = client.beta.messages.tool_runner(
    model="claude-sonnet-4-6",
    max_tokens=4096,
    tools=tools,
    messages=messages,
)

for message in runner:
    messages_list = list(runner._params["messages"])
    print(f"Messages={len(messages_list):2d}")
```

The variable `client` is `anthropic.Anthropic()`, `tools` contains her `@beta_tool` functions, and `messages` is the starting prompt. In the tutorial's run on `claude-sonnet-4-6` without compaction, this count read 1 on the first turn and 73 on turn 37.